`extraKnownMarketplaces` is the key under which a Claude Code settings file declares plugin marketplaces, and Claude Code attempts to add a declared marketplace at startup. The attempt fails when the marketplace has a reserved name such as `constructor`, one of the member names every JavaScript object has. The resulting message, `Claude Code reserves this name and cannot register a marketplace under it`, shows up on the **Errors** tab in `/plugin`. That wording applies from v2.1.296; earlier versions failed such adds with an internal error.